**Worked example: from three questions to one prompt score**

This example follows the numbers in the prompt evaluation (eval) walkthrough from the Claude Academy course "Claude with Google Cloud's Vertex AI". The prompt under test, v1, is a Python template:

```python
prompt = f"""
Please answer the user's question:

{question}
"""
```

**Producing the pairs.** The dataset holds three questions: "What's 2+2?", "How do I make oatmeal?" and "How far away is the Moon?". Each one replaces `{question}` to form a complete prompt, and each complete prompt is sent to Claude. The responses, such as "2 + 2 = 4" and "Add hot water to dry oatmeal.", are kept beside their questions.

**Grading.** Every question-answer pair then goes to a grader, which measures response quality objectively by assigning a score, typically between 1 and 10. The three pairs receive 10, 4 and 9.

**Averaging.** The individual scores are combined into a single figure for the prompt: (10 + 4 + 9) / 3, given as 7.66. That number describes how v1 performs over the whole dataset.

**Testing a revision.** Version 2 appends one more specific instruction:

```python
prompt = f"""
Please answer the user's question:

{question}

Answer the question with ample detail
"""
```

After the entire process is run again, v2 scores 8.7.

| Version | Added instruction | Average score |
|---|---|---|
| v1 | none | 7.66 |
| v2 | "Answer the question with ample detail" | 8.7 |

The higher average is objective evidence that, in this example, the added instruction improved the prompt.